A client's request for proposal (RFP) already names what the client cares about, so a tailored proposal borrows that language. It also helps to open with the challenges recorded in the discovery notes, pair each with how the seller addresses it, and cap the slide at a fixed number of bullets, such as four. After Claude drafts the deck, a follow-up prompt asking for an executive summary rewrite can request all of these changes.